The Taskaid connector lets Claude work inside Taskaid, a personal workspace for task management and day planning. According to its Claude marketplace listing, it gives Claude three broad jobs. Claude can capture a task at the moment it comes up in a conversation, it can find and update that task later on, and it can keep the plan for the day current.